**Java: which entry point gets automatic refusal fallback?**

*Registered the Anthropic SDK's refusal-fallback middleware in Java. Which method do my requests need to go through?*

Send them through `client.beta().messages()`. The built-in refusal-fallback middleware acts on requests made with the beta Messages client: when one of them is declined with `stop_reason: "refusal"`, it is sent again to a fallback model. The accessor is spelled differently across the SDKs:

- Java: `client.beta().messages()`
- C# and Go: `client.Beta.Messages`
- PHP: `$client->beta->messages`
- Python and the default form: `client.beta.messages`

The middleware does nothing unless it is registered, and on a streaming request it can return the refusal without a second send, even with a fallback model remaining.